**Q: Does one permission cover both connecting our bucket and testing the connection? This is for EFS on Claude Platform on AWS, using a hand-written policy.**

No, those are two separate `aws-external-anthropic` actions. For Enterprise Frontier Safeguards (EFS), which is in beta, a custom IAM policy should allow both of them on `Resource: "*"`:

- `RegisterAccountExternalStorage` lets the principal connect a storage destination.
- `ActivateAccountExternalStorage` lets the principal run **Test setup** in the Claude Console.

The second action matters as much as the first, because workspaces can use your bucket only once **Test setup** passes. Both go on the IAM principal that you sign in with. If that principal has the `AnthropicFullAccess` policy instead, the permission to set up storage is already included.